# Spend caps by app status in Linked billing

In Linked billing, a beta feature of Claude Platform OAuth, a customer links their organization to a developer's app. The customer's spend cap limits what the developer can bill them each month. The approval page, where a person agrees to link, labels it a monthly spend limit. The rules below bind the person who links and also the customer's Admin and Billing members in the Claude Console.

| Question | Testing, in review, or not approved | Live |
| --- | --- | --- |
| Must a cap be set on the approval page? | Yes, $50 USD or less | No, it's optional |
| What does the amount field start with? | $50 USD | Nothing, it's empty |
| Is **Continue without a limit** offered? | No | Yes |
| Can the cap be removed in the Console? | No | Yes |
| How high can the cap go? | $50 USD | No practical maximum |

Saved caps survive a status change in both directions.

**From testing to live.** A cap saved during testing remains after the app goes live. Nothing lifts it automatically, but the customer may now raise it or remove it.

**From live to review.** When the developer sends a change to a live app for review, organizations that are already linked keep their setting, even a cap above $50 USD or no cap at all. A change to a cap during that period follows the testing column. Meanwhile **Who can link** returns to **Test users only**, and the earlier **Test users** list reappears and can be edited.